**Worked Example: From a Plain-Language Search to a List with Harmonic**

Suppose an analyst has added Harmonic to Claude from the Claude marketplace and wants to assemble a set of startups along with their founders. The steps below map that job onto tools named in the Harmonic listing.

**Step 1: Find candidates.** Harmonic lets users find companies that match specific criteria by stating those criteria in natural language. The tool with that name is `search_companies_natural_language`. A second tool, `typeahead_company_name`, is named for company names instead of criteria.

**Step 2: Fill in the details.** The listing has two enrichment tools, `enrich_company` and `enrich_person`. Harmonic's detailed company profiles include funding, location, founders and network connections, so the analyst can learn from a profile who founded a company and where it is based.

**Step 3: Look up specific records.** Three lookup tools are available: `get_companies_by_id` for companies, `get_persons_by_id` for people and `get_investor_by_canonical` for an investor.

**Step 4: Keep the companies.** Harmonic supports creating and managing lists. The analyst makes a list with `create_company_list`, fills it with `add_companies_to_list`, and reads it back with `get_company_list_entries`.

**Step 5: Keep the founders.** People have a parallel set of list tools. `create_people_list` starts the list, `add_people_to_list` puts the founders on it, and `get_people_list_entries` retrieves its entries.

The analyst finishes with one list of companies and one list of people, each handled by its own trio of tools.